# Rollout checklist: Resumable Messages across clouds and models

A team that calls Claude from several clouds can use these four checks before enabling Resumable Messages, the Claude Platform feature that lets a request pause and a later request resume the turn.

**1. Accept the beta terms.** The beta header is `resumption-2026-10-08`. Being a beta, the feature falls under your agreement with Anthropic, such as the Commercial Terms of Service, and under the Beta Services section of the Service Specific Terms.

**2. Match each deployment to a platform.** Every row below is in beta.

| Platform | Restriction |
| --- | --- |
| Claude API | None listed |
| Claude Platform on AWS | None listed |
| Claude Models on Google Cloud, Anthropic managed or Google managed | None listed |
| Microsoft Foundry | None listed |
| Amazon Bedrock | Not in AWS GovCloud |
| Amazon Bedrock (bedrock-runtime) | InvokeModel only, not Converse; not in AWS GovCloud |

**3. Match each model ID.**

- Fable: `claude-fable-5-2`, `claude-fable-5-1`, `claude-fable-5`
- Mythos: `claude-mythos-5-2`, `claude-mythos-5-1`, `claude-mythos-5`
- Opus: `claude-opus-5-6`, `claude-opus-5-5`, `claude-opus-5`, `claude-opus-4-8`
- Sonnet: `claude-sonnet-5-6`, `claude-sonnet-5-5`, `claude-sonnet-5`
- Haiku: `claude-haiku-5-5`

**4. Audit every code path that reads a response.** Pauses happen with streaming and without it, so both paths need to look at `stop_details.resumption`. A resumable turn carries this value:

```json
{"type": "available", "token": "..."}
```

Two other types exist: `unavailable`, and `available_on_other_model`, which appears at a refusal. Because more types can be added, compare the type with `available`. A check written as "anything except `unavailable`" is wrong today at a refusal and would misread any future type.